# How to create demo sessions and capture their IDs (Claude Agent SDK, Python)

This procedure follows the Claude Cookbook session browser tutorial, published March 30, 2026. It needs an Anthropic API key, loaded here from `.env`.

**1. Install a recent SDK.** Session management functions arrived in `claude-agent-sdk` v0.1.51, so that is the minimum version.

```
pip install -U "claude-agent-sdk>=0.1.51" python-dotenv
```

**2. Pick a model and a project directory.** The tutorial chose `claude-haiku-5-5` because its demo sessions are short and should be cheap and fast; a real product should use whatever model fits its agent. A dedicated `cwd` directory keeps the demo apart from your real Claude Code sessions.

**3. Run one turn and read the session ID.** With tools disabled and a cap of one turn, token usage stays minimal.

```python
import os
from pathlib import Path
from dotenv import load_dotenv
from claude_agent_sdk import ClaudeAgentOptions, ResultMessage, query

load_dotenv()
MODEL = "claude-haiku-5-5"
DEMO_DIR = str(Path("session_browser_demo").resolve())
os.makedirs(DEMO_DIR, exist_ok=True)

async def run_one_turn(prompt: str) -> str:
    opts = ClaudeAgentOptions(
        model=MODEL,
        cwd=DEMO_DIR,
        max_turns=1,
        allowed_tools=[],
        setting_sources=[],
        permission_mode="default",
    )
    session_id = None
    async for msg in query(prompt=prompt, options=opts):
        if isinstance(msg, ResultMessage):
            session_id = msg.session_id
            preview = (msg.result or "")[:80]
            print(f"[{session_id[:8]}] {preview}...")
    if session_id is None:
        raise RuntimeError("No ResultMessage received; check API key and SDK version.")
    return session_id
```

The ID comes from the `ResultMessage` that `query()` yields. Its `result` field holds the final text and can be empty, which is why the code writes `msg.result or ""` before slicing.

**4. Repeat for several prompts.** In a notebook, `sid = await run_one_turn("Write a haiku about merge conflicts.")` produces one session; three prompts produce three sessions to browse.